**When Anthropic traffic arrives from outside the fixed ranges**

An allowlist holding only Anthropic's fixed outbound ranges won't match every call in every deployment. Certain calls arrive from unlisted, changeable addresses, which happens on Claude Platform on AWS and on some other clouds and regions. OpenTelemetry trace deliveries are a specific case: if you use Claude Platform on AWS, they are sent from addresses outside the fixed ranges, and those can change as well.